**Which builder class describes an MCP server by URL for a Managed Agent, and what package is it in? Java SDK.**

It's `BetaManagedAgentsUrlMcpServerParams`, in `com.anthropic.models.beta.agents`. Give it a name and a URL, then pass it to `addMcpServer` on the agent's builder:

```java
import com.anthropic.models.beta.agents.BetaManagedAgentsUrlMcpServerParams;

AgentCreateParams.builder()
    .name("GitHub Assistant")
    .model(BetaManagedAgentsModel.of("claude-opus-5-6"))
    .addMcpServer(BetaManagedAgentsUrlMcpServerParams.builder()
        .name("github")
        .url("https://api.githubcopilot.com/mcp/")
        .build())
```

In Claude Managed Agents (beta) this declaration carries no authentication; credentials belong in a vault that the session attaches. To give the agent the server's tools, also add a `BetaManagedAgentsMcpToolsetParams` whose `mcpServerName` is `"github"`. Create the agent once during setup with `client.beta().agents().create(...)` and reuse its ID, keeping that call out of the request path.